`/export-data`, a command in the Claude for Microsoft 365 Install plugin, exports a copy of a user's data from the Claude Office add-in. The copy contains four things: chat history, skills, MCP (Model Context Protocol) registrations, and settings. The plugin's listing on claude.com describes the export as something done before a machine is rebuilt.